**Q: Is there an Anthropic course for people who want to use Claude through Amazon Bedrock?**

Yes. Claude Academy, at academy.claude.com, offers a course titled "Claude with Amazon Bedrock". It opens with a course introduction that gives an overview of Claude models, and then moves through eight modules in this order:

1. Working with the API
2. Prompt evaluations
3. Prompt engineering
4. Tool use
5. Retrieval Augmented Generation
6. Features of Claude
7. Model Context Protocol
8. Agents

A final assessment quiz comes after the Agents module. The course therefore starts with API basics such as making a request and ends with agent topics such as Claude Code and Computer Use.